Knowing which release of the Claude API's Python SDK is actually installed is an early step in upgrading from 0.x to 1.x. A manifest such as `pyproject.toml` gives the declared requirement, while the environment itself reports what is installed. To get the installed version, import the package and print its `__version__` attribute:

```bash
python -c "import anthropic; print(anthropic.__version__)"
```